# Decision guide: retry, work around, or prevent? Recovering lost state in Claude Code

Some Claude Code failures can be fixed and retried, while others leave nothing to recover. Match your situation below.

**You resumed a session that is more than a month old, and `/rewind` says `No files were restored`.**
Work around it. The retention sweep removes a session's file backups, by default about 30 days after the session last saved one. The checkpoints remain listed even though the files behind them may be gone, and another `/rewind` fails identically when the backups no longer exist. Ask Claude to reverse its edits, or take the files from version control.

**You chose Restore code, and Claude Code couldn't write or delete a file.**
Retry. Fix whatever blocks the write, such as file permissions, then run `/rewind` again.

**You often return to old sessions.**
Prevent the loss. Raising the `cleanupPeriodDays` setting keeps backups longer in future sessions.

**A rewind on a version before v2.1.260 looked successful, but files still contain Claude's edits.**
Those versions silently skipped files whose backups were missing, so the rewind appeared to succeed. Undo the remaining changes by asking Claude to reverse them or by restoring from version control.

**The line below the input box says `CLAUDE_CODE_SKIP_PROMPT_HISTORY is set`, and you didn't intend that.**
Fix it for the next session only. Look for the variable in your shell profile, a wrapper script, or a parent process that exported it. Remove it from the shell or script that launches `claude`, then start a new session. What you've already sent in the current session won't be saved retroactively.